**The `archiveInactiveSessions` setting**

`archiveInactiveSessions` controls automatic archiving in the Claude Code VS Code extension. Use it to change how many days without activity pass before a session is archived, or to turn automatic archiving off. The default is 14 days. Sessions that are open, unread, or in a group are exempt from automatic archiving. Being archived doesn't protect a session from deletion: Claude Code's automatic cleanup, which deletes sessions after 30 days by default, still removes archived ones.